**Formatted output plus appended assistant message: rejected**

*Our retry helper always tacks the refusal's assistant content onto the messages and sends the fallback credit token. On one endpoint it fails with this:*

```text
fallback_credit_token: the appended-assistant retry form is not available for requests with output_format set; resend the original request body (without the appended assistant message) to redeem this token.
```

*We never send anything called `output_format`.*

The message refers to `output_config.format`, which that request set. Under Claude's fallback credit beta, such a request can't redeem its token by continuing the partial response. Resend the original body with the token and without the assistant message. One exception applies: if server tools also ran before the refusal, the token can't be redeemed in either form, so discard it.